An engineer at a logistics company runs a research agent with Claude Managed Agents in a `self_hosted` environment, where her own worker process executes the agent's file and bash tools. The agent reads carrier web pages successfully, yet her worker's logs show no such requests. She starts sketching a page-download handler in case something is missing.

No handler is needed. The `web_search` and `web_fetch` tools in the prebuilt `agent_toolset_20260401` always run on Anthropic's servers, in `cloud` and `self_hosted` environments alike. Her worker is responsible only for the file and bash tools, which is why the web traffic never passes through it.

To control which carrier sites those two tools reach, she restricts them with `allowed_domains` or `blocked_domains` in the toolset's configuration.